The `WithOptions` method gives Anthropic C# SDK code a temporarily modified configuration for Claude API calls. Any client has it, and so does any service. The modified configuration runs on the connection and thread pools that already exist, and the client or service on which `WithOptions` was called keeps its original settings afterward.